Will asking for a second look make answers from Claude Opus 5 more accurate? It will not. The model is already good at spotting its errors and repairing them unprompted, so a request to look again piles onto work that is happening anyway. What changes is the cost, which goes up, while results stay unimproved. Lines of this type, including "double-check your answer" and "re-verify before responding," are re-check instructions, and prompts for Claude Opus 5 should leave them out.